Renée teaches watercolor online and sells her lessons through Kajabi. She already uses Claude to think through her plans, and she wonders whether it can work on the business where it actually lives, so she doesn't have to carry every result over by hand.

The Kajabi connector is made for this. It is listed in the Claude marketplace at claude.com/marketplace/plugins/kajabi, under the tagline "Build and grow your Kajabi business with Claude." According to the listing, the connector lets Claude manage a creator business directly inside Kajabi. For Renée, that means the work happens in Kajabi itself, covering things such as courses, email broadcasts and offers. To start, she opens the Kajabi listing and selects "Add to Claude," which opens in a new tab.